Half-finished subtitle translations sit in the `/workspace` files of sessions at an animation distributor, whose team wants its agent servers back on 0.16.x. The deployment is self-hosted Claude Managed Agents, with sandboxes on Google Kubernetes Engine (GKE). Two warnings apply to 0.16.x and earlier.

The first concerns a redeploy, which runs the old release on the migrated database. Sessions that the new release served can fail or end after that rollback, and they can lose their `/workspace` files. The translations are exposed to this.

The second concerns the cluster version. With sandboxes on GKE, go back to 0.16.x or earlier only if the cluster is still on GKE 1.35. Restoring the database backup doesn't avoid this condition, because it holds for both rollback methods, redeploy and restore.